Kenji designs an in-chat timesheet for a landscaping crew whose members mostly work from their phones. He wants the submit button to stay clear of the message box and the header to stay clear of the cutout at the top of the screen.

The timesheet is a widget in an MCP app, an MCP server that also serves interactive components rendered in the chat. According to Anthropic's `build-mcp-app` skill, widgets in the Claude host receive four measurements in pixels:

```
hostContext.safeAreaInsets: {top, right, bottom, left}
```

The skill says to honor these values to account for device notches and the composer overlay. Kenji's widget can read the host context through the `App` class from `@modelcontextprotocol/ext-apps`, which offers `app.getHostContext()` and `app.onhostcontextchanged`, and then keep its header and button inside the area that the four insets leave free.